During a plugin customization, a retail chain's systems administrator finds the connector she wants in the directory, but its listing shows no web address. She worries that she cannot add it to the plugin.

She still can. According to the cowork-plugin-customizer skill in Anthropic's anthropics/knowledge-work-plugins repository, some MCP directory entries have no `url` because the endpoint is dynamic: the admin provides it when connecting the server. A missing `url` in a `search_mcp_registry` result can therefore be expected for such servers.

These servers can be referenced in the plugin's MCP config by name instead. If the MCP server name in the config matches the directory entry name, it is treated the same as a URL match. She should give the server in her config the same name as its directory entry.